**`inferenceBedrockAwsDir`**

`inferenceBedrockAwsDir` is a configuration key for Claude Desktop on 3P with Amazon Bedrock. Its value is the directory that contains the AWS configuration files. Set it when those files are not at the default location. By default, the AWS config file that defines a named profile is `~/.aws/config` on macOS and Linux and `%USERPROFILE%\.aws\config` on Windows.